A security analyst named Tomás already reviews records from his company's other systems in one set of tools. His developers have begun using the Claude Platform, and he wants to see who is doing what there, notice when settings change, and bring that information into the tools his team already has.

The Claude Platform Compliance API covers these three jobs. Anthropic describes it as letting security and compliance teams track user activity, monitor configuration changes, and integrate Claude usage data into their existing compliance infrastructure.

This works because the API exposes an activity feed, a log of security-relevant events across the organization that admins can fetch by program. Tomás asks an admin to have the Anthropic account team enable the API, then to create an admin API key for querying the activity feed endpoint.